**Q: Every time I ask Claude for a deck, I paste in our brand colors and my list of banned buzzwords. Is there a way to stop repeating myself?**

Yes, and those two things go in different places.

Brand elements belong in your organization's design system. Once the organization has set up its colors, type and components in Claude, deck and design artifacts come out on brand.

Your own house style belongs in a skill, which lets you teach Claude your taste once. Put your tone, layout habits and words to avoid in it, and you don't have to restate them with each artifact request. In your case, the colors go in the design system and the buzzword list goes in the skill.